A platform engineer at a game studio writes a job that swaps out the add-ons in each of his company's Claude Tag groups. It works for most groups, but one keeps answering with a 400 error.

His job calls Update Bundle Plugins, part of Anthropic's beta organization API for Claude Tag. The endpoint replaces the Plugins that a Bundle holds, with the Bundle named by `{bundle_id}` in the path:

```
POST /v1/organizations/claude_tag/bundles/{bundle_id}/plugins
```

One documented cause fits what he sees. Some Bundles are managed in claude.ai, and an update of one of those returns 400. He should check whether the failing Bundle is one of them. If it is, the 400 is the expected response, and this endpoint will not replace that Bundle's Plugins.